Risk detection, the session review feature of self-hosted Claude Managed Agents, depends on your inference provider in two ways. First, data: every check sends the provider the content of each session it reviews, and a credential that shows up in a tool result is part of that content. Second, cost: each review is a call to Claude Haiku 5.5 made through the provider, and your organization is billed for it.